A chief technology officer is planning next year's headcount. Her data pipeline currently needs several specialists, and model tuning keeps taking over the development calendar. She asks whether a lean company can run this with fewer hands.

Aura Intelligence offers one example. According to Anthropic's case study, Aura, which uses Claude in Amazon Bedrock, transformed its machine learning pipeline from a traditional structure requiring multiple specialists into a system that a single engineer can manage entirely. The case study says Claude eliminated the four to five engineering sprints previously required for fine-tuning. The solution also enabled automated quality assurance (QA) processes, with AI-powered pipelines ensuring consistent accuracy at scale. This efficiency lets Aura serve more clients while keeping its lean startup structure.